**`instructions`: optional, per session, length-capped**

`instructions` is a string you may add to a `memory_store` resource when creating a Claude Managed Agents session. Its job is to tell the agent how to use that memory store (a persistent collection of text documents, in beta) during this particular session. The agent sees the text next to the store's `name` and `description`. The cap is 4,096 characters.

```python
{
    "type": "memory_store",
    "memory_store_id": store.id,
    "instructions": "Check before starting any task.",
}
```

The example shows the Python form; C# and Go spell the field `Instructions`.